Darnell built a warehouse assistant and described a stock lookup function to Claude. When a worker asks how many pallets remain, the reply ends with no number, and his lookup function never runs. He wonders whether the request broke.

Nothing broke; this is tool use in the Claude API. According to the evaluation data in the Claude Cookbook guide "Retrieval augmented generation" (July 2, 2024), a response whose `stop_reason` is `tool_use` means that Claude has decided to use a tool. The next moves belong to Darnell's application:

1. Extract the tool name and input from Claude's request.
2. Run the tool code client-side, here his stock lookup.
3. Send the outcome back to Claude in a `tool_result` content block.

Until that `tool_result` goes back, Claude does not have the pallet count from his lookup.